"Summarization with Claude", the Claude Cookbook guide from August 2024, recommends using at least 2 examples when prompting Claude to summarize. Supplying several examples in a prompt is called multi-shot prompting. The guide reports that multi-shot was a really good first attempt in its work on legal documents, and it suggests incorporating the technique alongside its advanced methods to improve performance further. Two is the stated minimum, so a prompt may include more.